A language-learning app adds a second audio server, and a developer wants the secret that Claude already uses to work there too. He sends only the longer host list, assuming that the stored secret carries over, and gets a `400`.

The Claude Tag API, a beta for Claude Enterprise organizations, requires the secret in two kinds of update to a Bundle's credential: one that lets the credential match more requests, and one that changes another field of `auth`. Leaving it out returns `credential_auth_required`:

```text
auth: must include the secret in an update that lets the credential match more requests or changes another field of auth
```

Adding a host widens what the credential matches, so his update falls under the first kind. He sends it again with the secret included in `auth`. In the C# and Go SDKs that field is spelled `Auth`.